Claude Opus 5.6, Claude Sonnet 5.6 and Claude Opus 5.5 have thinking permanently on in the Claude API. Two forms of request are valid and equivalent: omit `thinking`, or send `{"type": "adaptive"}`. Sending `{"type": "disabled"}` returns a 400 at every effort level, and so does a thinking budget. Depth is governed by `output_config.effort`, which is `medium` by default on these three models.

```python
response = client.messages.create(
    model="claude-opus-5-6",
    max_tokens=16000,
    output_config={"effort": "low"},
    messages=[{"role": "user", "content": "Name three prime numbers."}],
)
```